How data is handled at the inference endpoint varies with the provider an organization has configured for Claude Desktop. Anthropic receives crash reports and product analytics unless they are turned off, and neither includes the content of prompts or responses. Managed configuration can disable them completely. These reports and analytics are the default telemetry of Claude Desktop on third-party (3P).